**Catching a bad field mapping early or late**

A mistake in the values assigned to PDF form fields has two chances to surface in an Agent Skill workflow. Before filling, `python scripts/validate_fields.py fields.json` tests the mapping, and Claude may not move on until reported errors are fixed. After filling, `python scripts/verify_output.py output.pdf` tests the result, and a failure sends Claude back to Step 2 to edit `fields.json` again. One check before the fill and one after it is the design of Anthropic's PDF form filling workflow example.